"We rescored it and it hardly moved, so why rebuild?" asks an engineer on a museum guide app. A Claude prompt there writes a collection of exhibit summaries, and an eval grades visitor answers drawn from them. Each prompt edit is compared with one baseline collection.

One hill-climb (a loop of editing a Claude app and rerunning a fixed eval) went wrong in just this way. Three builds from the same, unedited prompt spanned about 7 points, while rescoring noise on the train mean, the average over cases read during iteration, was near ±1.4. Every edit had been compared against a single baseline build, so the loop could not tell any of them from the default.

The `/claude-api hillclimb` workflow guards against this before round 1: rebuild the baseline artifact two or three times with the prompt unchanged, and require an edit's effect to clear that spread.